`actionItem.value` is the key field of the Zoom Team Chat `interactive_message_actions` event, which fires on a button click; it holds the value the developer defined for that button. The example handler in the partner-built Zoom plugin (Anthropic's knowledge-work-plugins repository) switches on it, replies in chat for each known case, logs anything else, and then returns status 200.

```javascript
switch (actionItem.value) {
  case 'approve':
    await sendChatbotMessage(toJid, accountId, {
      body: [{ type: 'message', text: '✅ Approved!' }]
    });
    break;
  
  case 'reject':
    await sendChatbotMessage(toJid, accountId, {
      body: [{ type: 'message', text: '❌ Rejected' }]
    });
    break;
  
  default:
    console.log('Unknown action:', actionItem.value);
}

return res.status(200).json({ success: true });
```